An engineer maintains a report-drafting tool with two deployments on AWS, one of them in AWS GovCloud. Long maintenance reports from Claude Opus 5 break off mid-sentence, and he would like both deployments to continue them instead of regenerating.

Resumable Messages are the Claude Platform feature for this. In beta, with the header `resumption-2026-10-08`, they let one assistant turn run over several requests, linked by a resumption token. Claude Opus 5 is supported on both Amazon Bedrock and Amazon Bedrock (bedrock-runtime).

The GovCloud deployment cannot use them. Resumable Messages are not available in AWS GovCloud on Amazon Bedrock, and the same exclusion holds for Amazon Bedrock (bedrock-runtime), so switching between the two offerings does not help. The engineer can adopt the feature in the deployment outside GovCloud, using InvokeModel rather than Converse if it runs on bedrock-runtime.